**How to read the sourcing record in Claude for Manufacturing**

The supplier-quote-request skill of the Claude for Manufacturing plugin tracks supplier responses at step 10. These steps locate a sourcing event's history, which persists between runs.

1. **Open the block.** State lives in `## Sourcing events` on the Open work page. From it, a new chat with no project finds who was asked, when the buyer said it was sent, who responded, who was chased and the decision. Because it is the buyer's own working record and not plant configuration, it is written without a gate and skips the two-turn approval of the `onboarding` skill.

2. **Find the event.** Each event has one `###` heading. A line with Trigger, Breaks, Due and Status follows, then a seven-column table:

```
## Sourcing events
### SRC-2026-10-14-PN-4471-B-BO — black oxide, PN-4471-B Rev 2 (Fairview)
Trigger: quote EH-RFQ-0912 line 1 | Breaks: 50, 200 each | Due: 2026-10-28 | Status: open
| Supplier | Approval | Drafted | Sent (per buyer) | Due | Response | Chased |
|---|---|---|---|---|---|---|
| VEND-5141 Example Metalworks | not confirmed approved | 2026-10-14 | 2026-10-14 | 2026-10-28 | none | - |
```

3. **Expect updates in place.** The entry is replaced with `put --block "Sourcing events" --entry <event id>`, and all other blocks and files on the page stay as they were.

4. **Follow the Response cell to a bid.** A bid ingested at step 11 is stored on the same page as `sourcing/<event-id>/<supplier-slug>.bid.txt`, and the cell points to that path. The file holds the record defined in `shared/contracts/supplier-bid.md`. It is not the supplier's PDF or email, because `source_ref` already points back to the original.